**Q: We run long `claude -p` jobs unattended. If a remote MCP server goes down partway through, does the whole run die?**

It doesn't. When a remote Model Context Protocol (MCP) server drops mid-session, Claude Code tries up to five times to reconnect. In `claude -p` runs, and equally in Agent SDK sessions, five failures leave Claude working without that server's tools until the server reconnects.

Recovery can still happen on its own. If the last attempt failed with a transient error, such as a timeout, Claude Code can keep retrying an HTTP or SSE server for up to about a day. Plan for the gap, because Claude can't call the server's tools while it is disconnected.